**A placeholder policy that locked everyone out**

Hana, a systems administrator at a design agency, pushed a draft policy that left the list of permitted model providers blank, planning to fill it in later. Staff now find that Claude Code won't start and prints:

```text
Your organization's managed settings allow Claude Code to use no API provider at all (allowedProviders is an empty list), so it cannot start on this machine.
```

In managed settings, the policy an organization deploys, `allowedProviders` lists the API providers Claude Code may use. An empty list permits none, so Claude Code cannot start.

A variant of the message covers a list that has entries, none of which Claude Code recognizes. Its parenthetical reads `(allowedProviders lists only unrecognized entries)` instead. The parenthetical therefore tells Hana whether the list is empty or holds only unrecognized entries, and she corrects the managed `allowedProviders` list accordingly.